Preparing payroll involves checking that cash covers the run, gathering hours worked, catching anything that looks off, and staging the run. A partner statement published in Anthropic's announcement of new small business workflows says these four steps can now be handled for the owner, who keeps the final say by reviewing and approving before any action is taken. The integration it describes is Gusto in Claude for Small Business.